When a chat message arrives in a Zoom meeting embedded with Component View (`ZoomMtgEmbedded`), the app hears about it through `chat-on-message`. Recording status is reported by `recording-change`. Media devices have two events, `media-sdk-change` and `device-change`, and the Component View skill of the Zoom plugin in anthropics/knowledge-work-plugins handles the latter with an argument-free callback, `() => { console.log('Device changed'); }`.

```javascript
client.on('chat-on-message', (payload) => {
  console.log('Chat message:', payload);
});

client.on('recording-change', (payload) => {
  console.log('Recording status:', payload);
});
```